Twenty-five hours logged for 200 pieces cannot be turned into 0.125 h/pc for an order of 50, since the share spent on setup is unknown. Setup is paid per job and run per piece, so a lumped total is never re-amortized. Quantity breaks are calculated instead from the highest-ranked source that does separate setup from run, with the lumped total displayed next to it at the quantity it came from. Anthropic's Claude for Manufacturing plugin holds every rung of the `quote-build` skill's hours ladder to this separation.